`tool_choice` is supported with limits in the OpenAI SDK compatibility layer for the Claude API. The limit concerns forced tool calls: on some Claude models, setting the field to `"required"` or to a named function returns a 400 error. Requests to those models should set `tool_choice` to `"auto"` instead of either forcing form.